**Where's the list of apps Claude can hook into? Can't find it in the desktop app.**

You're looking for the Connectors directory, which lists the connectors that Anthropic and other providers offer. A connector links Claude to an outside app or service so Claude can find information and take actions there.

The directory's address is https://claude.ai/customize/connectors. In the Claude desktop app, select **Customize** in the sidebar, then **Connectors**. If your sidebar shows **Plugins** instead, select **Plugins**. From there you can search by service name or browse the categories, then open a connector's page to begin connecting it.